**Same label, different amount of thinking**

A configuration file that pairs Claude Fable 5 with `xhigh` effort can be pointed at Claude Fable 5.1, but the unchanged label doesn't guarantee unchanged thinking. Level names don't map to a fixed quantity of thinking from one model to another, so the choice that won on the older model needs checking again. The step to schedule during the move to Claude Fable 5.1 is a fresh effort sweep: starting at the default `high` and testing the remaining levels on your own evals.